**Must I rewrite auth and throttling headers to test Claude?**

*I was told Anthropic uses entirely different headers, so my proxy, which passes along `authorization` and inspects OpenAI's remaining, reset and retry headers, would need a rewrite before I can try Claude with the OpenAI SDK.*

Those particular headers need no renaming. The OpenAI SDK compatibility layer, which lets OpenAI client code reach the Claude API, fully supports these six:

- `authorization`
- `retry-after`
- `x-ratelimit-remaining-requests`
- `x-ratelimit-remaining-tokens`
- `x-ratelimit-reset-requests`
- `x-ratelimit-reset-tokens`

The credential does change: replace your OpenAI key with a Developer API key from the Claude Console. Two related headers are exceptions as well. `x-ratelimit-limit-requests` and `x-ratelimit-limit-tokens` are not returned, and their values are in `x-ratelimit-requests` and `x-ratelimit-tokens`. The layer is intended mainly for testing and comparing models, not as a production-ready solution for most use cases.